The Claude Team plan includes monthly API credits for the Claude Platform that are calculated per seat. Each Standard seat adds $20 and each Premium seat adds $100. The amounts are pooled, and the total is capped at $500 a month. Anthropic announced these Team credits on October 7, 2026.